**Claude Duet and Claude widgets: how availability compares**

Two product updates listed on Anthropic's Claude Resources page (claude.com/resources) are tied to specific subscription plans, and their conditions differ.

Claude Duet is an app for busy professionals. In it, Claude works as a proactive agent, meaning that Claude comes to the user first. Widgets are a separate feature: a user asks Claude to build a custom widget for the Home Screen of an iPhone, iPad, or Android device.

| | Claude Duet | Claude widgets |
|---|---|---|
| What it is | An app where Claude is a proactive agent for work | Custom Home Screen widgets that Claude builds on request |
| Release stage | Out of research preview | Beta |
| Plans named | Pro, Max, Ultra, and Team | Pro, Max, and Ultra |
| Getting started | No waitlist | Update the Claude app |

The plan lists overlap on Pro, Max, and Ultra. Team appears in the list for Claude Duet but is not among the plans named for the widget beta.

Geography is the other condition to check for Claude Duet. When it left research preview, it became available in more than 150 countries. Anthropic said at the time that it was working to bring the app to the European Economic Area (EEA), the UK, and Switzerland next.

The two also differ in who starts the exchange. A widget begins with a request from the user, who asks Claude to build it. Claude Duet is described the other way around, with Claude making the first move.